`include_inherited` set to `true` tells the Claude Tag API to return the settings that apply after inheritance. Those values come from several levels, such as the Slack channel, its workspace and the organization's Slack defaults. If the API can't read one of those levels, the `GET` request returns `503`. The remedy is to send the request again. The Claude Tag API is a beta feature that only Claude Enterprise organizations can access.